**Decision guide: keep a bulk review in-house or hand it off**

Teams using the corporate-legal plugin in Anthropic's claude-for-legal repository have two routes for reviewing a large batch of documents. One is the `tabular-review` skill, which builds a cited grid of data points. The other is the `ai-tool-handoff` skill, which passes bulk review to Luminance or Kira. The `tabular-review` instructions give the following guidance.

**Can `tabular-review` handle the documents?** If so, use it. The skill calls itself "the in-house option for anything it can handle."

**Can it handle only part of them?** Its advice is to "run it first, hand off the residue." The in-house run comes first, and whatever remains goes to Luminance or Kira through `ai-tool-handoff`.

**Is the corpus too large?** Size is one of the two stated reasons for using `ai-tool-handoff`.

**Does the team prefer a dedicated platform?** Preference is the other stated reason, and it also leads to `ai-tool-handoff`.

**Did an extraction turn up a problem in a single document?** A different skill applies. When a cell reveals an issue, for example a poison pill or a MAC (material adverse change) clause that references a specific earnings target, Claude is instructed to note it and to suggest running `diligence-issue-extraction` on that document.

**Is the aim to avoid reading the documents?** `tabular-review` does not serve that aim. By its own description it makes reading faster, and it is not a way for a lawyer to skip the reading.